**I assumed leaving out `max_iterations` meant an unlimited revise loop in Claude Managed Agents. Wrong?**

Wrong, there is always a cap. `max_iterations` is the optional integer on the `user.define_outcome` event, the event that starts an iterate, grade and revise loop against a rubric in the Managed Agents beta. Omit it and the value is 3. You can raise it, but 20 is the highest number allowed, so no setting gives an unbounded loop. For a task that probably needs more than three rounds, state the number yourself, for example `"max_iterations": 5`. The figure is a ceiling and not a target: the loop finishes earlier if the artifact meets the rubric or the run is interrupted.